A team lead worries that her main agent will repeat whatever a helper tells it about a broken vacuum. She asks whether the helper's answer gets a second look.

Anthropic's anthropics/single-agent-loop-kit repository addresses this in step 4 of its process, the step for calling a subagent as a tool: let the main agent check the conclusion against data it can read cheaply.

In the support-desk example's as-tool run on 2026-10-09, that part was skipped. The main agent there is the router, which routes every request and writes the final reply, and it has no data tools. All it can do is compare the conclusion from `diagnostics` with the `evidence` list inside the same result. Giving the router `lookup_error_code`, the tool that has the fix for an error code, would have been a second change, and the person had asked for only one.